# Choosing the `tool` value for a `tool_addition` block

In the Claude beta Messages API, a block with `type: "tool_addition"` is a mid-conversation directive that makes a tool available. The model is offered that tool from the block's position in the conversation onward. The block's `tool` field takes one of four shapes, and the right one depends on where the tool comes from.

**One tool declared in the request's `tools`.** Use `tool_reference` with the name the model uses to call the tool. The name must match `^[a-zA-Z0-9_-]{1,128}$`.

```json
{"type": "tool_addition", "tool": {"type": "tool_reference", "name": "lookup_order"}}
```

**One tool on an MCP server.** Use `mcp_tool_reference` with `server_name` and the tool's remote `name`, the same pair that an `mcp_tool_use` block carries. A plain `tool_reference` will not do, because it does not accept the composed `{server}_{name}` form that the server assigns to MCP-resolved tools.

```json
{"type": "tool_addition", "tool": {"type": "mcp_tool_reference", "server_name": "tickets", "name": "search"}}
```

**All tools on an MCP server.** Use `mcp_toolset_reference`, which takes only `server_name`.

```json
{"type": "tool_addition", "tool": {"type": "mcp_toolset_reference", "server_name": "tickets"}}
```

**A tool that `tools` does not declare.** This case needs the `inline-tools-2026-09-15` beta. Under it, `tool` may be a `tool_definition` object whose `definition` holds the same object a `tools` entry would hold, of any kind that `tools` accepts. That beta also lets `tool` refer to a tool defined earlier in `messages`, such as one an earlier `tool_addition` block defined. If the inline definition is an `mcp_toolset`, the request additionally requires `mcp-client-2026-09-15` or a later MCP beta.